**`app.getHostContext()` and `app.onhostcontextchanged`**

`app.getHostContext()` reads the host context, the information such as theme and display mode that the host gives an MCP app widget. Anthropic's `build-mcp-app` skill says to call it after `connect()`. Its counterpart in `@modelcontextprotocol/ext-apps`, `app.onhostcontextchanged = (ctx) => {...}`, subscribes to live updates, for example when the user toggles dark mode or expands the widget to fullscreen. In the example, `applyTheme` is the widget's own function.

```js
app.onhostcontextchanged = (ctx) => applyTheme(ctx.theme);
await app.connect();
applyTheme(app.getHostContext()?.theme);
```